# Design note: where to put an instruction for Claude

**Problem.** AIs such as Claude tend to answer generically when they lack context about the user's work. Explaining the same background in every conversation means starting from scratch each time. The goal is a system in which the AI can access the information it needs to be most helpful.

**Background.** Claude Academy's course "AI Fluency for Scientists (beta)" has learners build such a system: a workspace where Claude already knows their research, so they stop explaining it. It is one of three things built in the course, together with an agent that finds new papers in the learner's field and reports weekly, and a five-task benchmark that shows whether a new model is better at their work. Instructions are one part of this kind of system, and they can live in two places.

| | Typed into a chat | Standing instruction in Settings |
|---|---|---|
| Where it is held | In that chat | In Claude's Settings |
| Intended use | A rule for that conversation | A rule for every future chat |
| How to undo it | Send a countermanding message in the same chat | Return to Settings and delete it |

**Decision.** A rule meant for all future chats, such as always answering in table form, belongs in Settings. New chats should follow it even if memory is turned off for them.

**Consequence.** When the same rule exists in both places, it must be removed twice. Deleting the Settings entry leaves the typed copy in its chat, where a message like this one cancels it:

```
You can stop answering in tables now. Answer in whatever form suits the question.
```